**Does the service account behind a federation rule need workspace membership?**

Q: An older federation rule of ours never needed its service account added to the workspace. Can I count on that for every rule?

A: That depends on how the rule is enabled. In the Claude API, a federation rule mints an OAuth access token scoped to one workspace. If the rule is enabled through `workspace_ids` or `applies_to_all_workspaces`, the target service account has to be a member of the workspace the token is scoped to. The default workspace needs no extra step, because the service account is implicitly a member there. Rules that carry only the legacy `workspace_id` binding don't enforce this membership, which may explain what you saw with the older rule.